**Q: Our team is on Google Cloud. Can Claude Managed Agents run its tools in our own sandboxes there, or is that limited to the Claude API?**

It works there, with one extra job for you. Self-hosted sandboxes are available in beta on three platforms: the Claude API, Claude Platform on AWS, and Claude Models on Google Cloud (Anthropic managed). The beta header is `managed-agents-2026-04-01`.

The Google Cloud difference concerns the worker, which is the process on your infrastructure that claims sessions from the environment's queue and executes their tool calls. On Claude Models on Google Cloud (Anthropic managed), you write that worker yourself, and it calls the Environments Work endpoints. Include that development in your plan, and remember that the feature has beta status on all three platforms.